**How do I run the anthropic-sdk-java tests? Any setup?**

Usually there is nothing to set up. Run the test script:

```sh
$ ./scripts/test
```

Most tests of the Anthropic SDK for Java talk to a mock server, a stand-in generated from the OpenAPI spec. The script starts that mock server for you and shuts it down once it finishes. You also don't have to pass a path to the spec, because its URL is read from the `.stats.yml` file. The one command therefore covers starting the server, running the suite and stopping the server again.